**Q: Does the `plugin.json` for a Claude Code mod need some flag declaring that it's a mod?**

It doesn't. A mod is a plugin and needs a manifest at `.claude-plugin/plugin.json`, but the tutorial mod `first-mod` has no special fields in it, only `name`, `version`, `description` and `author`:

```json
{
  "name": "first-mod",
  "version": "0.1.0",
  "description": "Counts Claude's tool calls, shows the count beside the spinner, and adds a /tally command",
  "author": { "name": "Your Name" }
}
```

The thing that makes a plugin a mod lives elsewhere: it is the `modules` key in `hooks/hooks.json`, which gives the path to your code. Creating mods requires Claude Code v2.1.287 or later.